Code that reads the response after creating a Claude Tag Bundle (a named set of access for Claude in Slack) can rely on `display_name` being set, but should expect null in `description` or `instructions` when the Bundle has none. The `id` begins with `capp_`, `type` is `"bundle"`, and `created_at` and `updated_at` are date-time strings for creation and the latest change. Together these fields form the `BetaClaudeTagBundle` object, which the beta Create Bundle endpoint of the Claude Tag API returns.